Extended thinking, the deprecated Claude API mode set by `thinking.type: "enabled"` with `budget_tokens`, places two restrictions on tool use. Forced tool calls are not allowed with it and return an error. Thinking between tool calls is possible only with a beta. Both rules matter when adding a thinking budget to a tool-using application on an earlier model such as Claude Opus 4.5.